**We copy Jira time entries into our own database every night. Is there a way to find just the ones that changed, so we aren't pulling everything each run?**

Yes. In the Jira Cloud REST API a time entry is called a worklog, and `GET /rest/api/3/worklog/updated` returns the IDs of worklogs changed since a timestamp. The jira-api skill in Anthropic's claude-tag-plugins repository lists this endpoint as the one meant for incremental sync. What comes back is IDs. To work with an individual worklog, use `/rest/api/3/issue/{keyOrId}/worklog/{id}`, which accepts `GET` to read it, `PUT` to edit it and `DELETE` to remove it. That path needs the issue's key or ID as well as the worklog's ID.